Before each chat, Tobias, a freelance translator on Claude Max, considers making a throwaway email account so that nobody looking at his conversations could trace them back to his real address. He has agreed to let his chats help improve Claude and wants his name kept apart from them.

Anthropic already handles that separation. When a user of Claude Free, Pro or Max (or of Claude Code with one of those accounts) allows chats or coding sessions to help improve Claude, the data is automatically de-linked from the user ID, such as the email address, before any review happens. De-linking means the conversation is detached from the account identifier. Tobias should still think before pasting highly sensitive material into the text of a chat, such as bank account details or login credentials, because Anthropic recommends care with those.